A `system` message with subtype `notification` is how Claude Code reports exhausted usage credits during fast mode in non-interactive mode with `--output-format stream-json` and through the Agent SDK. The message appears on the message stream and carries the text "Fast mode disabled · Out of usage credits". It arrives once per turn for as long as credits are out. Despite the wording, fast mode stays on in these sessions, and each rejected request is retried at standard speed and pricing.